Explanations of why a task could not be done are billed as output tokens on the Claude API, even if the application only needs to know that the task was not done. A sentinel string avoids that spend. The model emits a marker such as `<CANNOT_REVIEW>` when it cannot proceed, and generation ends there. The feature that makes the exit happen is stop sequences, with the sentinel registered as one.